A backend developer has spent two days on a search-and-replace script that works for easy cases and breaks whenever the surrounding code matters. He suspects the method itself is the limit, not his script.

Spotify hit the same ceiling, as Anthropic's case study recounts. Before Claude was added, every transformation in Fleet Management, Spotify's framework for changing many repositories at once, required engineers to write deterministic scripts. These used either abstract syntax tree (AST) manipulation, which edits code through its parsed structure, or regex patterns, which match text.

Writing such scripts demanded specialized expertise, so most automated changes stayed simple. Complex semantic migrations, the kind that require understanding context and making judgment calls, remained manual and labor-intensive. Spotify needed transformations that understood the meaning of code, not just its structure, and turned to the Claude Agent SDK.